Laying out the bull case against the bear case, meaning the optimistic and pessimistic arguments in a sector's key debates, comes near the end of an industry landscape report. That stage also considers catalysts that could shift the sector narrative, thematic bets expressible through the sector, and where the best risk/reward opportunities lie. It is the fifth step, Investment Implications, of sector-overview in Anthropic's anthropics/financial-services repository, whose README says nothing in it constitutes investment advice.